Turning on `allow_mcp_servers` permits the MCP server endpoints configured on an agent in Claude Managed Agents, with no need to repeat their domains in `allowed_hosts`. It is one of the opt-in fields of `limited` networking, the deny-by-default policy for an environment, and it is `false` when left out.

```json
{
  "networking": {
    "type": "limited",
    "allow_mcp_servers": true
  }
}
```

Its scope is the agent's configured MCP endpoints. No hosts are added for the `web_search` or `web_fetch` tools by this flag.